**Q: A colleague mentioned Whiteboards and Sheets in Claude and I assumed they were third-party add-ons. Are they? And can I see when an admin switches them on or off?**

Both are Anthropic's own: Whiteboards and Sheets are two of its built-in Artifact types. Each has an organization setting that lets members create that type, and the Compliance API logs changes to those settings separately. In the feed from `GET /v1/compliance/activities`, open a `ClaudeOrganizationSettingsUpdated` activity and scan its `updates` array. The type `artifact_type_whiteboard_enabled` (singular "whiteboard") marks a change to the Whiteboards setting, and `artifact_type_sheets_enabled` marks a change to the Sheets setting. Both entries carry `previous_value` and `current_value`, which are optional booleans that may be null.